The image token formula in the Claude Academy course on Claude with Google Cloud's Vertex AI converts an image's dimensions into the number of tokens it counts as:

```
tokens = ⌈width / 28⌉ × ⌈height / 28⌉
```

The ⌈ ⌉ brackets mean rounding up to a whole number. Under this formula a 1000 × 1000 pixel image gives ⌈35.7⌉ × ⌈35.7⌉ = 36 × 36, or 1,296 tokens.